After enabling `code_execution` on the Claude API, a developer may want to see what Anthropic's servers actually ran for a request and what was returned. If the turn involved server tools and nothing else, Claude has already been given that output by the server-side loop when the response arrives, unless the loop stopped early, most often because it paused. The evidence of that work appears in the response as `server_tool_use` blocks.